`SplitScore` is a score object in the hillclimb state schema (v2), the format behind hillclimb eval reports. Only `score`, a number, is required.

```ts
{
  score:  number,
  ci_lo?: number,
  ci_hi?: number,
  n?:     number,
  significant?: boolean,
}
```

The optional `significant` boolean is measured against the baseline variant. If it is false, the report greys out the score and attaches the badge "within noise".